**Can I ask Claude an ordinary-English question about my firm's past work through Litera, and what do I get back?**

Yes, through a feature called Firm AI Search, which is part of the Litera connector for Claude and is powered by Litera Foundation. It takes plain-language questions about clients, matters, people, packets, and content across the firm. Answers arrive as a table that you can review. Litera presents the feature as a way to find the experience behind the next matter. To use Firm AI Search, your firm must have the matching Litera Foundation product, and the results cover only what you, as the signed-in user, are authorized to see.